# Worked example: deciding whether a log line counts as use in openshell-policy

In the openshell-policy quickstart (anthropics/claude-quickstarts), `promote` keeps network rules that agent sessions used and `shrink` removes those they did not. Both depend on the OCSF events that each OpenShell sandbox supervisor streams to the gateway. Take this event:

```
NET:OPEN [INFO] ALLOWED /usr/bin/curl(58) -> example.com:443 [policy:curl_example_com_get engine:opa]
```

It shows a binary with its pid, a host and port, and a closing `[policy:<rule> engine:<engine>]` token. The agent chooses the binary's path and the host (and, on HTTP lines, the request path), so the collector applies three tests.

1. **Strict parse in `shorthand.py`.** The line must hold one event, no control characters, exactly one policy token in last position, and no spaces or brackets where the agent's text goes. The supervisor writes the token after everything the agent chooses.
2. **Known rule.** `curl_example_com_get` must be a rule of that sandbox's current policy.
3. **Listed binary.** Since this is a connection, the rule must list `/usr/bin/curl`.

A line failing any test is dropped and never counts. Usage is then tallied by `firewall_rule.name` from allowed Network Activity (4001) and HTTP Activity (4002) records.

Now change the case to a rule with no `protocol: rest`. The connection is logged under the rule's name and counts, while the request appears on a second line without a rule name and is dropped. If the connection is opened by a child of the listed binary, such as a `git` helper, OpenShell's enforcement permits it, but the log shows the child's path and test 3 drops the line. A rule of this kind used only through children therefore shows no use at all. The collector is stricter than enforcement here, and the error runs toward less access.